**Support ticket: "Messages left the sessions column for one analyst"**

*Reported by the reporting team:* An analyst keeps one long chat in Chat and Cowork unified. In List User Activity from the Claude Enterprise Analytics API, her messages used to land in `chat_cowork_unified_metrics.sessions`. Lately many land in `chat_cowork_unified_metrics.chat`. Her habits have not changed.

*Response:* The pattern fits the session rule that began rolling out on November 20, 2026.

Under the previous rule, her chat counted as a session from the moment it moved into a Cowork cloud session (a sandbox where Claude runs code) and continued to count on later days. Uploading some file types could trigger that move. A chat stayed on this rule until the gradual rollout arrived, and older chats like hers could be reached later than new ones.

Under the new rule, a session opened only when Claude, for the first time that UTC day, successfully ran a Bash command, created a file, or edited a file in the chat. It closed at the end of the UTC day. Messages sent before that moment counted in `chat`, and messages after it counted in `sessions`, so `message_count` could rise or fall in either object.

Neighboring fields were affected too:

1. `connectors_used_count` and `distinct_connectors_used_count` split like messages in most chats, and each could be higher or lower when added across both objects.
2. Tool actions and file edits counted in `sessions` during the session, so `action_count` and `file_edit_count` could be higher or lower.
3. Skill and plugin use counted in `sessions` even on days when no session opened, which can explain skill activity beside a zero session count.

*Status:* Closed as expected behavior.